**Generating Sections 8-11 in the clinical-trial-protocol skill**

The clinical-trial-protocol skill in Anthropic's life-sciences repository tells Claude to generate Sections 8-11 of a protocol according to the selected template, following its structure and regulatory requirements and adapting the content to the specific intervention and indication. Four inputs supply the data: the sample size results in `waypoints/02_sample_size_calculation.json`, the intervention metadata, the Phase 1 clinical research summary and the existing protocol draft. Its quality principles are comprehensive over brief and specific over generic.